The managing partner of a small firm is planning next year's training. His firm subscribes to a legal research and assistant product with several features, and he asks whether connecting it to Claude gives lawyers all of those features or only some.

For the CoCounsel Legal connector for Claude, the starting point is one capability. The connector launches with Westlaw Deep Research, which runs jurisdiction-specific research across U.S. federal and state law and returns fully cited reports with Westlaw and Practical Law source links.

Its README, in Anthropic's claude-for-legal repository, says the connector "will expand to additional CoCounsel Legal capabilities over time." That is a statement about the future. The partner can therefore build his training around Deep Research, the capability that the connector launches with for CoCounsel Legal subscribers.